To get her ticketing site's code in front of an agent, a concert promoter's developer has been telling it in the prompt to clone the project, with her access token typed right into the message.

Claude Managed Agents can mount a GitHub repository into the session instead. In the Python SDK, the `resources` list of `client.beta.sessions.create` takes an entry of type `github_repository`:

```python
import os

session = client.beta.sessions.create(
    agent=agent.id,
    environment_id=environment.id,
    async_tools={"type": "enabled"},
    resources=[
        {
            "type": "github_repository",
            "url": "https://github.com/owner/repo",
            "mount_path": "/workspace/repo",
            "authorization_token": os.environ["GITHUB_TOKEN"],
            "checkout": {"type": "branch", "name": "main"},
        }
    ],
)
```

`url` identifies the repository, `mount_path` says where it is mounted, and `checkout` selects the `main` branch. The `authorization_token` is read from the `GITHUB_TOKEN` environment variable, which keeps it out of the prompt and the script. The agent and environment referenced here must be created beforehand.